**`ClaudeAgentOptions` in the Python Claude Agent SDK**

`ClaudeAgentOptions(...)` is the configuration object for an agent in the Python Claude Agent SDK. You pass it to `query`, the entry point that creates the agentic loop, and change the agent's behavior by setting its fields. The tools you pre-approve, the permission mode and the system prompt all sit side by side in this one object:

```python
from claude_agent_sdk import ClaudeAgentOptions

options = ClaudeAgentOptions(
    allowed_tools=["Read", "Glob"],
    permission_mode="acceptEdits",
    system_prompt="You are a senior Python developer. Always follow PEP 8 style guidelines.",
)
```

The TypeScript SDK's counterpart is the `options` object passed to `query`.